`extra_headers`, `default_headers` and `ANTHROPIC_CUSTOM_HEADERS` are where custom HTTP headers are supplied to the `anthropic` Python SDK. During an upgrade from 0.x to 1.x, every header map found under these names gets two checks. One looks for duplicate casings, meaning the same header appearing with different capitalization. The other looks for header values whose type is `bytes`.